**`permission_suggestions` doesn't mirror the permission dialog**

The `permission_suggestions` array that Claude Code passes to a `PermissionRequest` hook isn't an exact list of the options you see, because each permission dialog builds its own. Some dialogs, such as the one for file edits, don't read the array and derive options from the request itself. A dialog that reads it can withhold an option whose suggestion stays in the array, for example when `allowManagedPermissionRulesOnly` hides rule-saving options. It can also offer options with no suggestion entry, such as **Yes, and switch to auto mode**, which changes the permission mode directly.